Quantifying design taste is an unusual evaluation problem, and it has to be solved before a model can be picked for creative work. One approach gives screenshots of a model's output to a different large language model (LLM), which judges whether the user's original intent was captured and whether the brand comes through. Mutiny, which generates branded sales assets with Claude, took this approach in a two-part internal benchmark, ranking this creative evaluation above the other part, a measure of tool-call accuracy.